# Briefing: trust boundaries in the Modal sandbox quickstart

**Subject.** The `managed-agents/self-hosted-sandboxes/modal` demo in Anthropic's claude-quickstarts repository runs managed-agent sessions in Modal Sandboxes. A webhook function claims work from a self-hosted environment, which is a work queue, and a runner inside each Sandbox executes the agent's tools.

**At the public endpoint.** `modal_sandbox_webhook.py` screens each request before touching the queue. The method must be POST, the body is capped at 1 MiB, and the signature is verified with `client.beta.webhooks.unwrap()`. The SDK poller drains the queue only after those steps.

**Inside the Sandbox.** The agent runs arbitrary bash, so it can read whatever the Sandbox holds. By default the environment key therefore stays in the webhook function, and the Sandbox receives the work item's per-session secret. `sandbox_runner.py` reads that secret from `ANTHROPIC_WORK_SECRET`, decodes the sessions token from it, constructs the client with the token, and calls `handle_item()`. The token is scoped to one session, so a leaked one cannot claim another session's work.

**Who can start compute.** The demo's README carries a billing warning: anyone able to create a session in your workspace with this `environment_id` gets a Sandbox on your Modal bill. It states the principle in one sentence: "The environment is the unit of trust." The request checks on the webhook govern which deliveries are accepted, while the ability to create a session with that `environment_id` is what leads to a billed Sandbox.